`VectorDB.load_data` prepares document chunks for embedding in the Claude Cookbook guide to retrieval augmented generation (RAG), published July 2, 2024. For every chunk record, the Python method builds one string from the record's `chunk_heading` and its `text`, and that combined string is what gets embedded. The original records are passed along as well and stored as metadata next to the embeddings.

```python
texts = [f"Heading: {item['chunk_heading']}\n\n Chunk Text:{item['text']}" for item in data]
self._embed_and_store(texts, data)
```